Dana sells logistics software and spends too much of her week switching between tabs to learn about the companies and people she is trying to reach. She wants Claude to help with that research while she works on her deals.

The Claude marketplace lists a plugin for this kind of work called Humantic AI, made by Humantic AI, Inc. Its listing describes it as "Buyer intelligence for sellers." The plugin links Claude to the Humantic AI service for four things: account research, people research, buyer signals and personalized email. Those four cover what Dana does by hand: looking into a company, looking into the individuals there, watching for signals from buyers and writing messages fitted to each person. To start, she opens the Humantic AI listing in the marketplace and uses the "Add to Claude" link.